The client-report skill in Anthropic's anthropics/financial-services repository tells Claude to write a brief market commentary tailored to the client's level of sophistication. It covers what happened in markets this quarter in 2-3 sentences, how that affected the portfolio, and the outlook and positioning rationale in 2-3 sentences. Retail clients get no jargon, while the text can be more technical for sophisticated investors.